**Q: Does Anthropic have anything ready-made for getting Claude to write a job offer letter?**

Yes. The HR plugin (`human-resources`) in Anthropic's `anthropics/knowledge-work-plugins` GitHub repository includes a slash command, `/draft-offer`, that drafts a complete offer letter for a new hire, with compensation details and terms. The plugin is designed primarily for Cowork, Anthropic's agentic desktop application, and also works in Claude Code. You can install it with these commands:

```bash
claude plugin marketplace add anthropics/knowledge-work-plugins
claude plugin install human-resources@knowledge-work-plugins
```

The usage form is:

```
/draft-offer $ARGUMENTS
```

Its argument hint is `<role and level>`, so the text you type after the command should name the position and its level.